`zoom-rest-api` is the skill in the partner-built Zoom plugin for Claude that handles deterministic work, according to the decision matrix in the plugin's "APIs vs MCP Routing" guide. The matrix sends it requests whose primary requirement is deterministic automation, configuration, reporting, scheduled jobs, or strict retries and error handling. The reason given is that the REST API offers direct control over requests, retries and idempotency.